When a newly released plugin version breaks something, an organization needs a way to return its members to the version they were using earlier. Anthropic describes a release pipeline that handles both ends of this: it uploads the new version, then moves members back to the previous one if trouble appears. This is Anthropic's illustration of the Plugins API, which eligible Claude Enterprise organizations can use.